A data analyst maintains a dashboard of how teams at his company use Claude. He would like one more column showing, for each file someone adds, which marking the file carried when it came in, and he is unsure which record to read it from.

The record to read is the file's upload event in the Activity Feed of the Compliance API. In the beta for Microsoft Purview sensitivity labels, announced Dec 9, 2026 for eligible Claude Enterprise organizations, that event can include the ID of the file's label.

Anthropic's own example: when someone adds a spreadsheet labeled Confidential to a project, the upload event for that spreadsheet in the Activity Feed can include that label's ID. Two details matter for his column. The value described is the label's ID, and Anthropic says the event "can include" it.